**Q: Dark mode for MCP app widgets. Recommended setup?**

The messaging reference in the `build-mcp-app` skill of Anthropic's `mcp-server-dev` plugin recommends toggling a `.dark` class on the document root based on `ctx.theme`, the host's `"light"` or `"dark"` value. Do it in two places on your `@modelcontextprotocol/ext-apps` `App`: inside `onhostcontextchanged` for live changes, and once after `connect()`.

```js
const applyTheme = (t) =>
  document.documentElement.classList.toggle("dark", t === "dark");

app.onhostcontextchanged = (ctx) => applyTheme(ctx.theme);
await app.connect();
applyTheme(app.getHostContext()?.theme);
```

On the CSS side, it advises keeping colors in CSS custom properties with a `:root.dark {}` override block, and setting `color-scheme: light | dark` so that native form controls follow the theme.